**`thinking` blocks that predate a compaction summary**

A `thinking` block in an earlier assistant turn was written by Claude with the entire conversation in view. Threshold compaction, a beta feature of the Claude Messages API (header `compact-2026-01-12`), replaces older context with a summary once input reaches a set token count. An application that reinserts recent turns after that summary also carries their `thinking` blocks into a history that has changed. On models with preserved thinking, such blocks fail the prefix check once the summary stands in for the original messages, and the failure can come back as a 400 error.